**Q: We changed the retention keys in Claude Desktop on 3P to keep a developer's sessions, but some old checkpoints are gone anyway. What else deletes things?**

Claude Code has a cleanup of its own, and the retention keys of Claude Desktop on third-party (3P), such as `codeSessionRetentionDays`, don't stop it. That cleanup deletes some of Claude Code's older files, such as checkpoints and large tool outputs.

It can reach conversations too. If Claude Code managed settings set `cleanupPeriodDays`, Claude Code also deletes Code session conversations older than that number of days. Other Claude Code settings can give those conversations an age limit as well, for example `desktopSessionCleanupPeriodDays` in user or managed settings. To keep a user's sessions, you have to change Claude Code's settings in addition to the retention keys.